Making a correction carry over to future runs takes three moves: state the correction, ask Claude to add it to the plugin, and save the plugin again once Claude presents the updated version. After the save, the following run picks up the new behavior. An owner who follows up on invoices at 15 days would teach /invoice-chase this way, and the same method sets the lead item for /monday-brief. Both are skills of the Claude for Small Business plugin.